**Will ultrareview comment on my pull request without my say?**

No comment appears on your `github.com` pull request unless you picked posting for that specific review. If you had Claude Code post the findings yesterday and review another PR today, today's run needs a fresh choice from you. This per-run opt-in applies to ultrareview, the cloud bug review in research preview that you launch with `/code-review ultra`, where posting requires v2.1.227 or later. The default that keeps findings off the PR is named `--no-post`.